Sam, a product manager, is in a Slack thread where the team has asked Claude to help with a difficult pricing question. He wants Claude to put more work into this conversation and looks for a way to say so from Slack itself. With Claude Tag in Slack, a person can mention Claude with `!effort` and a level to set how hard Claude works in that thread. Sam mentions Claude in the thread and includes:

```
!effort xhigh
```

Here `xhigh` is the level, the one that Anthropic's changelog gives as its example. The setting applies to the thread where Sam sends the mention. This ability shipped the week of December 14–18, 2026.